A domain-only mistake takes the short route through the Claude Enterprise MCP tunnel correction. After `tunnel.domain` (Helm) or `TUNNEL_DOMAIN` (Docker Compose) has been edited, the fix skips the credentials stage, where a connect token would be stored and the tunnel made to trust the install's certificate authority (CA). The next stage is **Deploy the correct value**. A research preview tunnel can take this route only from release 3.0.0.